A staff engineer at a retailer faces an inventory codebase with thousands of files to modernize and wonders how the work gets divided among AI agents and what keeps it aimed at the right result.

Step 5 of Anthropic's September 2026 guide "How to prepare for AI-driven code modernization projects" covers building and refining what it calls the agentic workflow. This is a custom Claude Code dynamic workflow that distributes the modernization across many smaller parallel subagent workstreams, and those workstreams produce the changes. The workflow is built around three things defined in earlier steps: the target (the tech stack and behavior the modernized code must have), the certificate (the conditions a change must meet to be considered correct), and the promotion policy (the path certified changes take into production). The engineer therefore settles those three before building the workflow.